**`AsyncHookJSONOutput` (Python Agent SDK)**

`AsyncHookJSONOutput` is one of the two shapes that a hook callback can return in the Python Agent SDK; the other is `SyncHookJSONOutput`. It defers hook execution. The type is a `TypedDict` with a required `async_` key, which must be `True`, and an optional integer `asyncTimeout` measured in milliseconds.

```python
class AsyncHookJSONOutput(TypedDict):
    async_: Literal[True]  # Set to True to defer execution
    asyncTimeout: NotRequired[int]  # Timeout in milliseconds
```

Write the key as `async_`, with the trailing underscore, in Python. The SDK renames it to `async` automatically when it sends the output to the CLI.